The workspace behind a code-review tool already has a customer-managed key attached. Setting up a bucket for safety data, the developer sees another KMS key being created and suspects a duplicate.

The two keys are separate. In customer-owned storage for Enterprise Frontier Safeguards (EFS), a Claude Platform beta, the bucket's KMS key is its default encryption key, so it encrypts whatever Anthropic writes to that Amazon S3 bucket.

The setup file, available from the Claude Console, creates it as a single-region key in the same AWS account and region as the bucket, with rotation turned on. Your account administers the key. Its key policy mentions neither Anthropic nor the IAM roles, so the developer should not expect to find either one when reading that policy.